**Raw HTTP calls for an early-access capability**

To try a Claude capability that is still in early access, the developer of a comic-script assistant bypassed his typed client and assembled requests by hand. The rest of the app uses the Anthropic TypeScript SDK, so he now maintains two code paths.

The SDK already covers this. Beta features are offered before general release so that developers can test new functionality and give early feedback, and most of them, though not necessarily all, are reachable through the client's `beta` property. A specific feature is switched on by listing its beta header, the string that identifies it, in the `betas` field of the message request. This example enables context editing:

```typescript
const client = new Anthropic();
const response = await client.beta.messages.create({
  model: "claude-opus-5-6",
  max_tokens: 1024,
  messages: [{ role: "user", content: "Outline page one" }],
  betas: ["context-management-2025-06-27"]
});
```

The Features overview shows the availability of Claude's capabilities and tools.